**How DeFi positions are laid out in the TRES balance validation report**

The `tres-asset-balance-validation` skill belongs to the TRES Finance plugin for Claude Code. It compares the balances of EVM-compatible wallets in TRES Finance with DeBank's data and produces a discrepancy report in which each wallet has its own card. The skill marks its layout rules as critical. They keep DeFi positions (liquidity pool, staking and lending holdings) apart from ordinary tokens.

Every wallet card must have two distinct sections in a fixed order. The DeFi Positions section comes first. It is a purple-themed box with background `#1a1033` and border `#7c3aed`, and it holds all position-related rows. The regular tokens table, with the standard balance comparison rows, sits below it.

Inside the box, each position asset row must carry a purple dot next to the asset name. The dot is an 8px CSS circle in `#a855f7`:

```html
<span style="display:inline-block;width:8px;height:8px;background:#a855f7;border-radius:50%;margin-right:6px;vertical-align:middle;"></span>
```

The skill tells Claude to use pure CSS shapes only. Emojis and inline SVGs are ruled out because they may not render in all viewers.

A position row that has a TRES match shows two badges. One is the purple `POSITION` badge, and the other is a match-status badge reading `MATCH`, `MINOR` or `MAJOR`.

Wallet cards in the HTML report are collapsible, but a card that contains DeFi positions should be expanded automatically with `<details open>`, so that a reader sees the positions immediately.